A validation error greets the developer of a trivia-night question writer right after she switches it to a different Claude model. Nothing else changed: the request still lists `web_search_20260209` with just a type and a name.

The cause lies in who may call the tool. The `_20260209` versions of web search and web fetch on the Claude API default to being called from a code execution container only. If the chosen model doesn't support programmatic tool calling, these versions require `allowed_callers: ["direct"]`, meaning Claude calls the tool itself. Leave it out on such a model and the API answers with a validation error telling you to set it.

```json
{
  "type": "web_search_20260209",
  "name": "web_search",
  "allowed_callers": ["direct"]
}
```

The request then bypasses the internal code execution step, so dynamic filtering of results does not run.